The board chair of a small literacy charity hears that the director wants to sign up for an AI offering aimed at charities and asks whether it amounts to a coupon on an ordinary subscription. Anthropic's answer is that Claude for Nonprofits is more than discounted access to Claude. The company describes it as the same frontier AI that the world's largest organizations run, set up for how nonprofits work and built with nonprofits. Nonprofit pricing is one of its parts. The others are skills and plugins for work like fundraising, marketing and hiring, free training, and a network of partners. Anthropic says these pieces are brought together so that a team has "a clear path from first login to real impact" on its mission.